**How to let one Claude artifact be shared by link while External sharing stays off**

External sharing is the organization setting on Claude Team and Enterprise plans that allows artifacts to be shared with anyone who has the link. An Owner can leave it off and still make an exception for a single artifact.

**Before you start:** the artifact must already be shared with your organization or with invited people. Otherwise it will not appear in the list used in step 2.

1. Go to Organization settings > Artifacts.
2. Find the artifact under Published artifacts.
3. Open its menu and select "Allow external sharing."
4. Confirm by selecting "Allow external sharing."

**What changes:** the artifact's owner can now share it with anyone who has the link. Every other artifact in the organization still has External sharing off.

**What visitors get:** anyone holding the link can open the artifact, and for most artifacts no Claude account or sign-in is needed. A doc or a sheet is different, because it opens only for people signed in to Claude, and they get view access only. A legacy artifact shared from a chat needs a Claude account too, and certain other artifacts reveal some or all of their content only after sign-in.

**Remember the exception later.** The way to keep artifacts inside an organization is to leave both External sharing and Email invitations outside your organization off. An artifact that you allowed with the steps above can still be shared by link under that configuration.